Expecting trouble, a developer at a seed bank drafted pages of step-by-step procedure for an agent that standardizes germination records. The agent, running Claude Fable 5.1, handled the method well but occasionally quit partway with a note about what it would do next.

More procedure is not what's missing. Claude Fable 5.1 can carry very long tasks with little guidance on methodology, particularly when the goal is clear. Early stopping is mitigated by a pair of system prompt additions:

1. A block that opens "You are operating autonomously." It tells the model not to ask about work already requested and to perform the next steps it has stated.
2. A block headed "# Delivering work." It defines the user's request as the scope of the deliverable.

Both belong in the prompt. If the seed bank has to limit prompt length, it should keep just the first, which retains most of the effect.